A museum's archive tool catalogs scanned letters in a session that uses dynamic workflows. A curator presses Cancel, the app sends an interrupt, and the workflow run is still open afterward. The developer then aims the interrupt at one of the run's threads, with no effect.

Both results are expected in Claude Managed Agents (beta). In a session with dynamic workflows, a `user.interrupt` event ends no workflow run. An interrupt whose `session_thread_id` names a run's thread stops nothing.

Pending tool calls differ as well. An interrupt closes the pending tool calls of other child threads, but you shouldn't rely on it to close those of a run's thread. The developer can tell which threads belong to a run by checking `workflow_run_id` in the thread list: it is `null` (`None` in Python) except on a run's threads. The Cancel button shouldn't report those threads as stopped.